# Decision Guide: Reading the Five Views in growth-pulse

The growth-pulse skill in Anthropic's Small Business plugin has Claude compute five views of a business and give each a status, using the cutoffs in `reference/thresholds.md`.

1. **Channel trend** compares revenue by channel with the last period and, where available, with the same period last year.
2. **Funnel conversion** counts leads in, qualified, opportunities and won, with the conversion rate between steps and the location of the biggest drop-off.
3. **Campaign return** sets spend against attributed revenue for each campaign and adds cost per lead.
4. **Product performance** lists the top three and bottom three by revenue and by growth rate.
5. **Customer sentiment** covers recent review scores, review themes, disputes and churn signals.

Any view lacking data is marked "n/a" and named in the appendix, so none disappears unnoticed.

Left unconnected, the five still amount to a dashboard, so the skill directs Claude to link them. It singles out these patterns as the ones that matter most:

| If the numbers show | The skill's reading |
|---|---|
| Spend and cost per lead both rising | The channel is saturating, not scaling |
| Strong lead volume with a falling win rate | The cause lies in lead quality or response speed, not marketing |
| One product carrying the whole trend | Growth is more fragile than the total suggests |
| Sentiment dropping while revenue holds | This is an early warning that reaches revenue two months later |
| A sharp drop-off at one funnel stage | That stage is usually worth more than any new campaign |

After checking these connections, Claude is to look for the single sentence that accounts for the period and open the pulse with it.